`Local Storage/`, a folder in the application-data directory of Claude Desktop on third-party (3P), can hold unsaved file edits in Claude Desktop 19.28495.1 or later. If a user edits a file in the **Code** tab and doesn't save it, the folder can keep the file's text so that the edit survives a quit. The edit expires after 14 days, and the app deletes it the next time that the app starts.